**We have one shop on Shopify and another on WooCommerce. What does the Windsor.ai plugin for Claude offer for each of them?**

Windsor.ai for E-commerce includes a separate skill for each platform, and both skills analyze and update a store through Windsor.ai. The `shopify` skill covers a Shopify store's orders, sales, revenue, average order value, refunds, products, variants, inventory, customers and discounts. The `woocommerce` skill does the same kind of work for a WooCommerce store, covering orders, revenue, products, stock and coupons. It can also update a WooCommerce product or change an order's status.